# Change request: move axt-verify to a release that rebuilds leaf version 0x02

**System.** The scheduled `axt-verify run` job, which checks our Access Transparency transparency log (beta). A leaf version defines the fields in the log entry for an event.

**Risk of not changing.** After the log begins writing `0x02`, a release that cannot rebuild it exits with status `1` and fails each event that has a `0x02` leaf. Events lacking the optional `user_profile_id` fail too. Leaves of version `0x01` are unaffected.

**Risk of changing now.** If the log has not switched, the new release verifies it as before, since it rebuilds earlier versions as well.

**Implementation.**

```bash
STATE=/var/lib/axt-verify/25f6429a-3293-49bf-afed-cb312911554b.state
cp "$STATE" "$STATE.before-upgrade"

go install github.com/anthropics/axt-verify/cmd/axt-verify@latest

axt-verify --org 25f6429a-3293-49bf-afed-cb312911554b --state "$STATE" run
```

The copy must be made before the new release runs for the first time. The `--org` argument, the `--state` path and the schedule stay as they are. The job reads its key from `ANTHROPIC_COMPLIANCE_ACCESS_KEY`.

**Expected result.** Any failures caused by the unsupported version disappear once the capable release runs on the existing state file. The append-only check continues from the end of the previous run.

**Backout.** Restore the earlier release and point `--state` at the `.before-upgrade` copy. Never hand it the live file after the newer release has saved to it: the earlier release would report a verification failure for every event that was waiting for a checkpoint. Backing out after the log has switched brings back the `0x02` failures described above.